A team that relocates its resources to a new Claude Console workspace can keep using the same `ant` CLI profile name, for example `other-ws`. Two things have to change: the workspace recorded on the profile and the token, which stays scoped to the old workspace if only the setting is edited. `ant profile set` handles the recorded workspace, and a second `ant auth login` under that profile supplies the new token.

```bash
# Record the new workspace
ant profile set workspace_id wrkspc_01... --profile other-ws
# Mint a token scoped to it
ant auth login --profile other-ws
```